**Q: Where does a shared screen get drawn when I build my own meeting window with the Zoom Meeting SDK on Windows?**

Screen share content gets its own window. In Custom UI mode, where your app supplies the meeting window, `CreateShareRender()` creates a second SDK child HWND (window handle) inside your parent window, apart from the one that `CreateVideoContainer()` creates for video. This share child window has a separate Direct3D (D3D) surface for the shared content. The Zoom plugin for Claude notes one extra requirement for it: the share surface needs `HandleWindowsMoveMsg()` to resync with DWM, the Desktop Window Manager, which matters when your parent window moves.